`inference.foundry.resource` and `inference.foundry.base_url` are alternatives on a self-hosted Claude Managed Agents server with the `foundry` provider: set one of them, never both. The resource setting holds the Foundry resource's name, which fills the default address `https://<resource>.services.ai.azure.com/anthropic`. The base URL setting holds another address for the resource, such as a proxy, and that URL ends in `/anthropic`. Neither has a default, and both apply to `foundry` only.